# Worked Example: A Todo API Built with the Ralph Loop Plugin

This walkthrough follows the quick-start command in the README of the Ralph Loop plugin for Claude Code. The user runs it once:

```bash
/ralph-loop "Build a REST API for todos. Requirements: CRUD operations, input validation, tests. Output <promise>COMPLETE</promise> when done." --completion-promise "COMPLETE" --max-iterations 50
```

**First iteration.** Claude Code works on the API and then tries to exit. The plugin's Stop hook, the script `hooks/stop-hook.sh`, blocks that exit and hands back the same prompt. All of this happens in the current session, with no external bash loop around it.

**Later iterations.** The prompt text is unchanged, yet the earlier work is still in the files. Each iteration sees those modified files and the git history, which lets Claude improve by reading what it produced before. According to the README, Claude runs tests, sees failures and fixes bugs based on the output.

**The end.** When all requirements are met, Claude outputs the completion promise, the phrase that signals completion, here `COMPLETE`.

**Strengthening the prompt.** For self-correction, the README recommends a test-driven development (TDD) prompt:

```markdown
Implement feature X following TDD:
1. Write failing tests
2. Implement feature
3. Run tests
4. If any fail, debug and fix
5. Refactor if needed
6. Repeat until all green
7. Output: <promise>COMPLETE</promise>
```

A larger project calls for incremental goals. The README advises dividing it into phases that each include tests, and outputting the promise when all phases are done.